**Why does Claude's token counter ask me for a `model` at all? I'm only measuring text, not generating anything. Can I put any Claude model there?**

No, the value matters. Counts from the Claude API's `count_tokens` endpoint (`POST /v1/messages/count_tokens`) are model-specific, so the request should carry the same model ID that your inference call will use. If your app sends its real traffic to `claude-opus-5-6`, count with `claude-opus-5-6`, as in this Anthropic Python SDK example:

```python
from anthropic import Anthropic

client = Anthropic()
MODEL = "claude-opus-5-6"

resp = client.messages.count_tokens(
    model=MODEL,
    messages=[{"role": "user", "content": "Summarize this support ticket."}],
)
print(resp.input_tokens)
```

Keeping the ID in one shared constant means the counting call follows along when you switch your inference model.